**The bash, code execution and text editor tools**

The bash tool in the Claude Messages API lets Claude request shell commands, which run in a bash session that keeps its state between commands. The code execution tool lets Claude run Python and Bash code in a sandboxed container. The text editor tool is an Anthropic-defined tool that lets Claude view, create and edit text files. All three are Messages API features.